A support team lead at a travel agency wants to understand last month's bot conversations and tidy up the message templates her agents send on WhatsApp. She has added the Palmate plugin to Claude and is unsure whether her kind of question is one it is meant to handle.

The plugin includes a skill named `palmate`, whose description states when it should be used. That description begins: "Use whenever the user mentions Palmate or their chatbot, live support or WhatsApp business messaging". Its examples include reading or analysing bot conversations, statistics and reports, along with WhatsApp templates and contact lists. Both of her tasks fall inside that description. By its wording, a mention of her chatbot, her live support or her WhatsApp business messaging counts just as a mention of Palmate by name does.